**Q: Once a subagent is exposed as a tool, how much of the main agent's prompt should I rewrite? I'm working through Anthropic's single-agent-loop-kit.**

Very little. Step 4 of the kit's skill takes the subagent out of the list of agents the main agent can hand off to, and out of every rule that names it. That makes the tool the only way to reach the subagent in the variant (the version of the system) being scored. Add at most one sentence on when to call the tool; the tool's own description should do most of that work. This prompt edit is the one part of the change that every task shares, so each line you touched gets listed in `change.md`, the change note kept in the variant directory.